The Cora plugin in the Claude Marketplace, which connects a company's customer operation to Claude, provides six tools. Its listing names them in this order:

- `activate_skill`
- `call_tool`
- `list_custom_skills`
- `load_custom_skill`
- `search_tools`
- `whoami`

Three of the names contain the word "skill", two contain the word "tool", and the remaining one is `whoami`.